**I assumed typing our AWS account into the Verification Portal was the whole job. Why isn't it linked yet?**

Entering the account is the first of three parts. To link a cloud account in Anthropic's Verification Portal, you identify the account, grant verification access, and then verify. That sequence holds for an AWS account, a Google Cloud project, or an Azure subscription.

Open the account from the **Linked accounts** page and check its status. **Waiting for verification** means it isn't linked yet, so click **Continue verification**. **Verification failed** also means unlinked, and the button there is **Retry verification**. Until verification succeeds, the attempt is saved only in your browser, so other admins see the account as not linked.